**Q: Am I right that the TRES Login History export can't take a currency or a date range?**

That's correct. In the tres-report-create skill of the TRES Finance plugin for Claude Code, the `LOGIN_HISTORY` report has a different shape from the other exports. Its query, `loginHistoryExport`, accepts only `exportFormat: String!`, `exportName: String!` and `outputFormat: ReportOutputFormat`. It has no currency, limit or timestamp arguments, and it returns `{ success reportId }`:

```graphql
query($exportFormat: String!, $exportName: String!, $outputFormat: ReportOutputFormat) {
  loginHistoryExport(exportFormat: $exportFormat, exportName: $exportName, outputFormat: $outputFormat) {
    success
    reportId
  }
}
```